**The diagnosis problem as Juno frames it**

Juno is a Claude-based AI health assistant that people with chronic illness use to talk through their symptoms by voice or text. Although its daily work is finding symptom patterns, the company describes diagnosis as its larger goal. Marshall Gould, Juno's co-founder and CEO, ties that goal to an experience that all of its users share: "The one thing every person with a chronic illness has in common is that they were once undiagnosed."

Anthropic's case study of Juno describes the problem in terms of both money and time, and the two descriptions have different origins. The cost estimate is the company's. By Juno's own figures, getting a diagnosis in the U.S. is often slow and expensive, on the order of $30,000 per patient. The time estimate comes from studies of rare conditions, for which the path is longest. Those studies have found that a correct diagnosis takes an average of 7.6 years to reach in the U.S., through visits to as many as eight physicians and two to three misdiagnoses along the way.

Gould uses the 7.6-year figure as the baseline for the company's ambition. He said that Juno wants "to take the average time to diagnosis from 7.6 years down to just a couple of months," adding, "if not days." That statement describes an aim, and the case study does not report it as a result.